Helping engineering managers see problems coming and head them off before they escalate is the aim that LaunchNotes CEO Tyler Davis set out in an Anthropic case study. He claimed that analysis which takes hours by hand becomes instant insights with his company's tool. That tool is Graph, the LaunchNotes developer productivity solution that has Claude in Amazon Bedrock as its foundation.